A product that runs on more than one Claude model or platform needs a rule for delivering late operator instructions. The rule is a lookup made in advance: given this model ID and this platform, is a system-role entry allowed inside `messages[]`? An error handler should not be what answers the question. If the answer is yes, the application sends a mid-conversation `role: "system"` message, which cannot be spoofed. If it is no, the Claude API request carries the text in a user turn as a `<system-reminder>` block, accepting that whatever can write user-visible input can also fake one.